Everything recorded in the Compliance API Activity Feed since your last poll can be collected by repeating one request with a moving cursor. Each pass stores the page, moves the cursor unless `first_id` is null, and exits once `has_more` is false. Saving the cursor comes last, outside the repetition.

```text
cursor = stored_cursor
loop:
  page = GET /v1/compliance/activities?before_id={cursor}&limit=5000
  store(page.data)
  if page.first_id is not null:
    cursor = page.first_id
  if not page.has_more: break
persist(cursor)
```

This procedure is the catch-up loop.